Why might a later system message fail on Amazon Bedrock when mid-conversation system messages are GA there? Check the API and the model. If the call goes through the Converse API, the feature is unavailable for every Claude model. If it goes through the InvokeModel API, an ARN-versioned model or an older Mythos model will not accept it. A related restriction affects agents that alter their tool set during a conversation: per the docs, InvokeModel is not a route for mid-conversation tool changes.